Exporting a presentation from Claude as PowerPoint corresponds to the tool `deck_export_pptx_url`, and exporting as PDF corresponds to `deck_export_pdf_url`. On the retrieval side, `deck_get_presentation` and `deck_list_presentations` are the tool names for fetching a deck and listing decks. The plugin that supplies these four tools is Brightdeck, listed in the Claude marketplace for creating presentations and slides compatible with PowerPoint.